For oversight, teachers can review inappropriate content that has been flagged, and parents can see their children's AI interactions. For learning, students can get feedback on work submitted as photo uploads and can talk to the assistant by voice. These four capabilities are ones Anthropic's case study lists for Claude as used in RileyBot, the K-12 learning assistant built by Sphinx AI, Caterham School's EdTech subsidiary.